**Declining to share a Claude Code session transcript**

To refuse once without sending anything, select **No** when Claude Code asks "Can Anthropic look at your session transcript to help us improve Claude Code?" To refuse and stop seeing the question in later sessions, select **Don't ask again**. The remaining choice is **Yes**, and unless it is explicitly selected, nothing is uploaded. This question can come after the "How is Claude doing this session?" rating and is distinct from it. It is the optional transcript-share follow-up.